Two keys are the right setup when claude.ai project IDs come from the source that lists everything. One key sets tags through the project tag endpoints (beta). The other holds `read:compliance_user_data`, a scope that opens all of the organization's chats, files, and projects to reading, which is why it stays off the tagging key. With the Compliance API turned on, that second key can call List projects, whose `id` values span all projects, even unused ones and deleted classic ones.